On her laptop, a developer at a language-tutoring startup exports an admin access token and runs a Python script to register the company's own encryption key. The request goes out with her everyday API key instead, because her shell profile still sets `ANTHROPIC_API_KEY`.

The Admin API calls for customer-managed encryption keys (CMEK) on Claude Platform need an access token with the `org:admin` scope. That token belongs in the `ANTHROPIC_AUTH_TOKEN` environment variable. When `ANTHROPIC_AUTH_TOKEN` and `ANTHROPIC_API_KEY` are both set, the SDK and the `ant` CLI send the API key, so she has to unset it:

```bash
export ANTHROPIC_AUTH_TOKEN="<access-token>"
unset ANTHROPIC_API_KEY
```

From that shell, a client built with `anthropic.Anthropic()` in Python can make the CMEK create, validate, and attach calls with the access token.